Does the model you picked accept the two top settings for token spend? Not every Claude model has all five, so the answer has to be looked up. Anthropic keeps a list titled "Models that support `max` and `xhigh`" on the Effort page of the Claude Platform documentation. Those two names are effort levels, listed after `low`, `medium` and `high`, and effort is the Claude API setting that controls tokens per response. A comparison program should include only the levels its model offers.